**Is hitting an output cap mostly a risk for certain Claude models, or for certain effort levels?**

In Anthropic's SWE-bench Pro coding runs, which limited each turn to 16,384 tokens, the cut-offs appeared only at higher settings of effort, the control that trades cost for intelligence. The threshold differed by model:

- **Claude Opus 5.5:** 2 attempts were cut off at `xhigh`, and none at `low`, `medium` or `high`.
- **Claude Fable 5.2:** 8 of 463 attempts were cut off at `high` and counted as failures, and none at `low`.
- **Claude Sonnet 5.5:** no attempt was cut off at `medium` or `high`.

So `high` stayed within the cap for Claude Opus 5.5 and Claude Sonnet 5.5, but not always for Claude Fable 5.2.